Product manager Declan hears that the company's OAuth app is showing a different name than last month. Nobody on the team remembers what it used to say, and he has been digging through old screenshots.

The Claude Compliance API activity feed (`GET /v1/compliance/activities`) keeps before-and-after values. The `platform_oauth_app_updated` activity includes an optional `updates` array. Each entry has a `type` naming the OAuth app field that changed, plus two strings, `previous_value` and `current_value`. With invented names, an entry looks like this:

```json
{
  "type": "display_name",
  "previous_value": "Route Planner",
  "current_value": "Route Planner Pro"
}
```

Declan finds the records whose `oauth_app_id` matches his app and reads the entries. Because `updates` is optional, any script that processes these records should handle one that arrives without the array.